A GitHub Actions job for a customer-support chatbot runs three `ant` commands in a row to update Claude access rules. The first succeeds and the second is rejected, although nothing in the environment changed between them.

The job configures Workload Identity Federation with environment variables, and that explains the failure. With variables or flags, every `ant` command exchanges the identity token afresh. By default Anthropic accepts an identity token with a `jti` claim only once, and GitHub Actions tokens carry that claim. The second command presents a token that was already used, so Anthropic rejects it.

A federation profile solves this. It caches the access token between commands, so later commands can use the cached token instead of each repeating the exchange. Any workload that runs more than one `ant` command should be configured with a federation profile in place of flags or environment variables.